**Q: We run several services against the Claude API. If we move to Workload Identity Federation, I assume we still keep a long-lived API key somewhere and rotate it, just less often?**

No. With Workload Identity Federation (WIF), there is no long-lived API key to store, rotate, or leak. Your workloads authenticate to the Claude API with short-lived OIDC (OpenID Connect) tokens instead. Those tokens come from the identity provider that your organization already runs, so the credential a service presents originates in your existing identity system. A workload set up this way has no permanent Claude API key in its configuration and no rotation schedule for such a key.